**Is there a ready-made file editor somewhere in the Messages API response that I just call? I can't find the part that saves the file.**

You write that part. Claude's text editor tool (`str_replace_based_edit_tool`, type `text_editor_20250728` for Claude 4 and later models) is client-side: Claude returns a `tool_use` block describing an operation, and your code touches the files.

Two pieces are needed. The first is a set of helper functions for reading, writing and modifying files, and it is worth considering backup functionality there so you can recover from mistakes. The second is a function that processes each of Claude's tool calls based on its command type: `view`, `str_replace`, `create` or `insert`. For important files, always create backups before allowing edits.